A sales development rep inherits a messy sheet from a meetup. Most rows carry an email address or a profile link, but a handful show only a person's name, typed in by hand at the door. She wonders whether those gaps will simply be filled in for her.

They won't. In List Mode, which the Common Room plugin's prospect skill uses to qualify a list the seller brings, the first step tells Claude to find one identifier per row: an email, a LinkedIn URL or a domain. Claude reports any row that has none of these, and the skill says to "never guess an email or domain from a name." The rep gets the name-only rows reported back to her as lacking an identifier, and none of them receives an invented address or company domain.